`templates/drift-analysis.md` is a template in the portfolio-rebalance-review skill of Claude for Financial Advisors, an Anthropic plugin kept in the GitHub repository anthropics/claude-for-financial-advisors. It lays out a "Portfolio Drift Analysis" for one household. Its header carries the preparation date, the advisor and the scope. The scope takes one of two values: analysis only, per advisor request, or full rebalance prep, in which case the draft rebalance plan, model mapping and rationale memo follow. The advisor's name is entered only as the advisor gave it, and otherwise the bracket is left for the advisor to fill.